Step 4 of the estate-and-tax-brief skill, part of Anthropic's Claude for Financial Advisors plugin, is titled "The Accounts — What They Actually Show". It pulls a household's actual titling (how each account is registered) and beneficiary data from the custodian, the portfolio platform and the alts platform, which covers alternative investments. The step sets a strict rule about evidence: an account's actual titling or beneficiary is whatever a system returned or the advisor supplied. Claude is told never to infer it from the account type, the account's name, the estate plan's intent or another account.